**Q: One slide in the deck Claude made is a cluttered mess, but the rest are fine. How do I fix only that one?**

Stay in the same Claude.ai conversation and iterate on the first output. Name the slide, say what is wrong with it, state the point it should communicate, and request alternatives. A prompt along these lines works: "Slide 7 feels cluttered and the data visualization isn't clear. Here's what I want to communicate: [your idea]. Can you suggest three different visual approaches? I'll pick the one that fits best." The same method applies to any section of the presentation that isn't communicating effectively, and asking for several approaches leaves the final choice with you.